**Q: Quick check: registration questions for a Zoom Events VOD channel are updated with PUT, not PATCH?**

Correct. In the Zoom Events API, the registration questions of a Video On-Demand (VOD) channel are read with GET and updated with PUT, both on one path under the hub and channel:

```
GET /zoom_events/hubs/{hubId}/vod_channels/{channelId}/registration_questions
PUT /zoom_events/hubs/{hubId}/vod_channels/{channelId}/registration_questions
```

The read operation is `getRegistrationQuestionsForVODChannel`. The update operation is `updateRegistrationQuestionsForVODchannel`, with a lowercase c in "channel", unlike the GET operation's ID. The final path segment is `registration_questions`, whereas an event's registration questions use `questions`. These are two of the four Video On-Demand Registrations operations in the Zoom plugin's Events reference, in Anthropic's knowledge-work-plugins repository, and the base URL is `https://api.zoom.us/v2`.